The Cube MCP server includes five tools whose names begin with `list_`, as shown on the Cube Software page of the Claude marketplace. They are `list_companies`, `list_connections`, `list_dashboards`, `list_planning_tables` and `list_tags`. The server is what links Claude to a customer's data in Cube, which describes itself as an agentic FP&A (financial planning and analysis) platform.